`{"type": "user.message", "content": [{"type": "text", "text": task}]}` is the single event that sets the agent working in a Claude Managed Agents (beta) session with dynamic workflows, where the agent may start runs for work with many pieces. The variable `task` is the text of the request. The event goes in the `events` list of `client.beta.sessions.events.send`, and that call comes after the session's event stream has been opened. In the Python SDK:

```python
# inside: with client.beta.sessions.events.stream(session.id) as stream:
client.beta.sessions.events.send(
    session.id,
    events=[{"type": "user.message", "content": [{"type": "text", "text": task}]}],
)
```